**A 404 for a brand-new event**

A news aggregation service requests a proof the moment an Access Transparency event shows up in its Activity Feed. Fresh events sometimes return `404`, and the on-call engineer gets paged.

The call is `GET /v1/compliance/transparency_log/inclusion`, from the Access Transparency transparency log (beta) in the Compliance API. Proofs verify against the newest published checkpoint, a signed statement covering the entries so far. This `404` says the checkpoint has not reached the requested position.

If the number came from a served event's `transparency_log_leaf_index`, the gap is temporary: a covering checkpoint follows shortly, and a retry after a brief wait is the fix. An index the feed never served gets an identical `404`, with no guarantee of ever being covered. Nothing in the response separates the two cases, so the service must know where its index came from.